Some IAM permissions on Claude Models on Google Cloud (Anthropic managed) are checked on the Anthropic organization instead of on a workspace. `usageAnalytics.list` is one, and the `externalKeys.*` permissions are others. A caller who needs these has to go beyond `roles/claude.user`. The predefined role that adds them while keeping all of the User role's permissions is Claude Admin, `roles/claude.admin`.